**True or false: five claims about authenticating to Claude**

**"An iPhone app that calls Claude has to ship with an API key."** False. App Attest is the Claude API authentication method for an iOS or macOS app. It reaches Messages and token counting in one workspace of a Claude Console organization.

**"Every way of authenticating to the Claude API leaves a key to rotate."** False. With App Attest, CLI sign-in through the `ant` command-line tool, or Workload Identity Federation (for CI, servers, and clusters that have an identity provider), the code receives a short-lived access token for a single workspace. Creating, copying, and rotating a key don't come up. A Developer API key is the method in which you create a secret and send it with each request.

**"Inviting members uses a different kind of credential from sending a message."** True. Organization management, such as inviting members or reading usage, goes through Admin API keys and tokens. An Admin API key can't call Claude.

**"The `AnthropicBedrock` SDK client goes with `bedrock-mantle`."** False. SDK clients such as `AnthropicBedrock` go with Claude on Amazon Bedrock (`bedrock-runtime`), as do the `InvokeModel` and `Converse` APIs. Claude in Amazon Bedrock (`bedrock-mantle`) is the path that serves the Messages API at `/anthropic/v1/messages`.

**"A Windows user can sign in with the `ant` CLI in WSL and run the code anywhere on the machine."** False. The CLI can be installed inside Windows Subsystem for Linux (WSL) with its curl install command, but code that depends on a sign-in made in WSL needs to run in WSL too, where it can find that sign-in.